After a rebrand, a tutoring marketplace moves the public address that serves its identity system's signing keys to a new hostname. The developer of the lesson-summary service, which calls the Claude API with SPIFFE workload tokens, lists what else has to change along with it.

Under Workload Identity Federation, two values have to be identical. One is the `issuer_url` of the federation issuer, the record in the Anthropic organization that describes who signs the tokens. The other is the `iss` claim on the JWT-SVIDs, the signed tokens that the SPIFFE issuer gives to workloads. Anthropic matches `iss` against the registered issuer when it validates a token.

In `discovery` mode, the shared value is the public URL of the trust domain's OIDC discovery endpoint. With the new hostname, both `issuer_url` and `iss` carry the new URL; in SPIRE, `iss` is set through `jwt_issuer` on SPIRE Server.